**Three mistakes to avoid when replying to paused code**

A text block next to the tool output breaks the first rule, because that user message may contain only `tool_result` blocks. Leaving out the ID that the paused response returned in `container` breaks the second, and the Claude API rejects such a request. Trimming or swapping tool definitions goes against the third: `tools` should repeat the original request's array, and the code can't resume once the code execution tool is missing. All three rules apply to the request that returns a tool result in programmatic tool calling, where Claude calls your tools from code using `code_execution_20260120` or a later tool version.